**I configured an askpass helper with `core.askPass` in the image's git config. It works in a shell, but the Claude Code self-hosted runner never calls it when cloning. Bug?**

No, it's deliberate. The runner clears `core.askPass` for its built-in clone and fetch, as one of several steps that disable interactive prompts. An askpass helper, the program git runs to obtain a credential, has to be set through the `GIT_ASKPASS` environment variable instead.

After you switch, make sure the helper works with no prompt, and store it where sessions can't write to it, because the runner's own git executes it. This applies to Claude Code self-hosted environments, in public beta on Team and Enterprise plans.